**Which plan do I need for the Claude Chrome extension? And am I stuck with one particular model?**

You need a paid Claude plan. Claude in Chrome, the extension that lets Claude read, click, and navigate websites, is available on Pro, Max, Ultra, Team, and Enterprise. On those plans you can use it in the Chrome side panel, in Claude Cowork, and in Claude Code.

There is no single required model, because Claude in Chrome is available on all public Claude models. One Enterprise condition applies to the side panel: it runs as a Cowork session only after an owner enables Claude in Chrome and Cowork in the cloud, and it uses the classic experience until then.